A founder builds an essay-feedback app whose costs rise with every Claude request. He has added a login that uses the customer's Claude account, and he assumes that once customers approve it, their usage will be charged to them. It isn't, and he wonders which setting he missed.

No setting is missing. The login is Sign in with Claude, a beta feature of Claude Platform, and approving a sign-in only shares the approved identity details. The approval gives his app no permission to use Claude on the user's behalf and no ability to bill the user.

Letting customers pay for the Claude usage in a product is the job of Linked billing, which is a separate feature. The founder should turn to Linked billing for the cost problem and keep Sign in with Claude for accounts.